**What's a sensible checklist when the Claude API's regex tool search skips a tool that I know is in the catalog?**

Start with the text being searched. The `tool_search_tool_regex_20251119` variant matches against four fields: tool name, description, argument names and argument descriptions. A miss means the pattern matched none of them. Next, try the pattern locally in Python:

```python
import re; re.search(r"your_pattern", "tool_name", re.IGNORECASE)
```

You can rule out capitalization, since matching is case-insensitive. On models that support tool search, such as `claude-opus-4-8`, Claude uses broad patterns like `".*weather.*"` instead of exact matches. Adding common keywords to the tool's description therefore makes it easier to discover.